**Is there a real product that layers these context techniques? I'd like to see how Anthropic does it before I design my own agent.**

Claude Code is a production example. It employs compaction, which condenses a long conversation into a summary so that work can continue, alongside two complementary memory systems for persistence across sessions.

The first system is CLAUDE.md files, written by the user, which hold instructions and rules. The second is auto memory, written by the model, which holds learnings and patterns that Claude picks up itself. Both are useful forms of memory in Claude Code. The design shows that memory can take different shapes for the same agent, one authored by the person and one authored by the model, while compaction deals with long conversations.